With a Google Cloud service account's key file in hand, the credential to create on a Claude Tag Bundle has the type `gcp_service_account_key`. When the secret is instead a private key for the OAuth 2.0 JSON Web Token (JWT) bearer flow, choose `oauth2_jwt_bearer`. Either credential lets Claude work with the service from Slack where the Bundle is attached. The Claude Tag API used to add them is in beta, and only Claude Enterprise organizations have it.